Exiting too early is the risk in a client loop that watches a Claude Managed Agents (beta) session with workflow runs, the executions of programs an agent writes to run many agents. Keep reading when the session waits on you (`requires_action`) or a turn ends with a run still open. Stop when the session terminates or a turn ends with none open. Write your own handling for `budget_reached`, `refusal` and similar reasons. A plain stop on `retries_exhausted` can come just before the server starts a turn unprompted. In Python, with `open_runs` tracking unended runs, the deciding value is the idle event's `stop_reason.type`.

```python
for event in stream:
    if event.type == "session.status_terminated":
        break
    if event.type == "session.status_idle":
        reason = event.stop_reason.type
        if reason == "requires_action" or (reason == "end_turn" and open_runs):
            continue
        if reason != "end_turn":
            print(f"Handle in your own code: {reason}")
        break
```